Rafael maintains an internal tool in a language with no example at hand, and he needs the raw HTTP request that gets a Zoom token for a backend acting on his firm's own account.

That is Zoom Server-to-Server (S2S) OAuth, and the Zoom plugin's OAuth flows guide (a Claude plugin in anthropics/knowledge-work-plugins) shows the request. The backend POSTs to `https://zoom.us/oauth/token` with these headers and form fields:

```
POST /oauth/token
Content-Type: application/x-www-form-urlencoded
Authorization: Basic {CLIENT_ID:CLIENT_SECRET}

grant_type=account_credentials
account_id={ACCOUNT_ID}
```

The value after `Basic` is the base64 encoding of `CLIENT_ID:CLIENT_SECRET`, the two joined by a colon. Zoom validates the credentials and responds with `access_token`, `expires_in`, `scope` and `token_type`. Rafael's tool then sends the access token as a Bearer token on its API requests, where it is valid for 1 hour.